**Q: Our company has a parent and two sister subsidiaries. If one of us contributes to the Anthropic SDK for Rust, who exactly is "You" in the contributor agreement?**

Section 1 of the Individual Contributor License Agreement v2.2 for the Anthropic SDK for Rust defines "You" (or "Your") as the copyright owner, or the legal entity authorized by the copyright owner, that is making the Agreement with Anthropic, PBC. For legal entities the definition reaches past the one that submits the work. The contributing entity, together with every entity that controls it, is controlled by it, or is under common control with it, is treated as a single Contributor. If your parent controls the contributing company and your sister subsidiaries are under that same control, all of them count as one Contributor.